For a monthly review, an engineering director asks how much uptime the payments service had last month against its reliability goal. A site reliability engineer pulls the figure from Datadog.

The goal is stored as an SLO, and the endpoint reference in the `datadog-api` skill of Anthropic's claude-tag-plugins repository covers three calls he needs. If he lacks the ID, `GET /api/v1/slo/search` is a faceted search with `query`, `page[size]` and `page[number]`. Those bracketed parameters need `curl -g` or percent-encoding.

Uptime over a window comes from the history endpoint:

```
GET /api/v1/slo/{id}/history
```

It takes `from_ts` and `to_ts` in Unix seconds, plus `target` and `apply_correction`. The unit matters, since the reference calls mixed-up timestamp units the most common silent-wrong-result bug. `GET /api/v1/slo/{id}/corrections` returns the SLO's status corrections.